# Design note: where an agent identity token can travel

Self-hosted Claude Managed Agents can attach a signed, short-lived JWT to an agent's MCP calls, through the `auth` or `agent_token_header` field of an MCP server entry. Possession is what counts: until the token expires, its holder can act as the agent at the token's audience, the receiver that the token names. Several controls keep the set of holders small.

**Destinations.** The `agent_identity` settings list `urls` for each audience, and these URL prefixes bound where the server sends a token:

```yaml
direct:
  audiences:
    - audience: https://mcp-gateway.example.com
      urls:
        - https://mcp-gateway.example.com
```

Tokens should go only to MCP servers whose operator you trust.

**Inside the session.** Under both fields, neither the model nor the worker that runs shell and file tools is handed the token. Should an MCP server repeat it in an answer, the Managed Agents server writes `[agent token removed]` in its place.

**The limit of that replacement.** It catches a simple echo only, such as a token quoted in an MCP tool's error message. An MCP server that cuts the token into pieces or encodes it differently can still place it in a tool result. The model reads that result, as can anyone with read access to the session's events, the worker among them.

**Downstream of a gateway.** A gateway should authenticate to each tool with its own credential. It should never hand the agent's token to the tool.

**Lifetime.** Removing the MCP server entry from the agent, or archiving the agent, stops the agent's tokens. Neither action cancels a token already sent. That token remains valid until its `exp`, by default no more than 5 minutes.